**Lab notebook: a week of cost experiments on a Claude API coding agent**

*Ground rules.* The agent now has an eval, an automated check of output quality, so the work can run as a hillclimb. I change one thing, score it on the eval, then keep or revert. This week covers only free wins, the levers that cut spend without lowering quality: prompt caching, input-token hygiene (with a prompt audit inside it), loop hygiene, output-token hygiene and batch processing. Anything that trades intelligence for cost waits until these are done.

*Monday.* Enabled prompt caching. The eval held and I kept the change. Caching is now permanent for this project and will stay on under every later experiment.

*Tuesday.* Audited the prompts and tool descriptions as part of input hygiene. Kept.

*Wednesday.* Started adapting a client-side prune recipe from the Anthropic cookbook to trim old conversation history, then stopped. Which history edits are valid is governed by Anthropic's Preserved thinking page, and neither the cookbook's recipes nor those in the cost guide account for it. The experiment is parked until I have checked the edit against that page.

*Thursday.* I wanted to ship a loop cleanup and an output cleanup together. I split them into two eval runs to respect the one-change rule. Kept the first and reverted the second.

*Friday.* Tried batch processing for the overnight refactoring jobs. Developers wait on some of this agent's results, so the log now records seconds next to dollars. Batch is the cost lever that adds latency above all others. The same column will be needed later if we re-run failed tasks at higher effort, which also lengthens response time.